`environment_id` and `initial_events` are two required arguments of `anthropic_beta_deployment` in the Anthropic Terraform provider. `environment_id` is a string giving the ID of the environment that defines the container configuration for sessions created from the deployment. `initial_events` is a list of events sent to each session immediately after it is created. The list needs at least 1 event and allows at most 50. A sample environment ID looks like this:

```terraform
environment_id = "env_011CZkZ9X2dpNyB7HsEFoRfW"
```